The audit checklist of the eval-audit-and-sweep skill (anthropics/cwc-workshops) defines boundaries for two latency metrics. Time-to-first-token (TTFT) runs from when the final, successful request is sent to when its first token arrives, and time-to-last-token (TTLT) runs from that same send to the arrival of its last token. Both should exclude four things: client-side retry loops and the backoff sleeps between them, time waiting in a local queue or semaphore before sending, connection setup that a real deployment would amortise away, and any post-processing after the stream closes.